The server API key and encryption key of self-hosted Claude Managed Agents are stored in a Kubernetes Secret normally called `cma-server-keys`, but under the earlier naming it is `cma-onprem-server`. Earlier naming applies when the server values file has `earlierNames: true`, a setting for deployments first installed on 0.15.0 or earlier. Likewise, the database password is in `cma-onprem-db` instead of `cma-server-db`, and the inference provider's credential is in `cma-onprem-upstream` instead of `cma-server-upstream`.